# Questions and Answers: Size, Position and Alignment in PowerPoint XML

These answers draw on the PowerPoint XML Reference of the Pitch Agent's pitch-deck skill in anthropics/financial-services, which shows patterns in OOXML, the XML format of PowerPoint files. Lengths in these patterns are expressed in a unit called the EMU.

**Where is a table column's width set?** Inside `<a:tbl>`, after the `<a:tblPr firstRow="1" bandRow="1">` element and its `<a:tableStyleId>`, the `<a:tblGrid>` lists entries such as `<a:gridCol w="1200000"/>`. The rows come after this grid.

**Where is a row's height set?** The row element carries it, as in `<a:tr h="370840">`.

**How is text aligned in a cell?** Each `<a:tc>` holds an `<a:txBody>` and an `<a:tcPr>`, and alignment sits in the paragraph within the text body. Numeric columns are centered, while text columns use `<a:pPr algn="l"/>`.

```xml
<a:tc>
  <a:txBody>
    <a:bodyPr/>
    <a:lstStyle/>
    <a:p>
      <a:pPr algn="ctr"/>
      <a:r>
        <a:rPr lang="en-US" sz="1000"/>
        <a:t>22.1</a:t>
      </a:r>
    </a:p>
  </a:txBody>
  <a:tcPr/>
</a:tc>
```

**How is a right arrow positioned and sized?** The arrow is a `<p:sp>` shape, identified by the id and name in `<p:cNvPr>`. Its `<p:spPr>` contains this transform, with `<a:off>` for position and `<a:ext>` for size:

```xml
<a:xfrm>
  <a:off x="3000000" y="2500000"/>
  <a:ext cx="500000" cy="300000"/>
</a:xfrm>
```

Alongside it are `<a:prstGeom prst="rightArrow">` for the geometry, `<a:solidFill>` for the fill color and `<a:ln><a:noFill/></a:ln>` for no outline.

**When may these elements be edited by hand?** Only three situations qualify: modifying properties of existing elements that python-pptx doesn't expose, fine-tuning cell formatting in a table that python-pptx already created, and adjusting specific shape properties unavailable through its API. Such edits are made on a backup copy.